# Troubleshooting webinar repurposing in Claude Cowork

**The Marketing plugin is not available.** If an admin manages plugins for your organization, the Marketing plugin, which holds skills for content and campaign work, may not have been made available yet. Skip that setup step. The prompt that drafts a blog post, LinkedIn thread, and social posts from a webinar works without the plugin.

**Drafts sound like generic marketing copy.** Check whether the prompt says where your published posts live. A phrase such as "Match the voice of our recent HubSpot posts" sends Claude to read those posts and mirror their sentence length and structure. The reading happens through a connector, the link you add for each tool Claude should use, so confirm that HubSpot is connected. You control its permissions and access.

**Draft angles overlap with planned content.** Add the optional Notion connector. It lets Claude read the content calendar so the angles don't repeat what is already scheduled.

**Reviewers want the long drafts in Docs.** Add the optional Google Drive connector, which lets Claude write long-form drafts to Docs and pull brand assets from Drive.

**A scheduled run could not reach the folder on your computer.** A scheduled task that uses a local folder needs the computer on and awake, with the Claude desktop app open, so Claude can access the files. For a task set to every Friday at 9am, those conditions must hold at that time. Scheduled tasks are set up by asking Claude or by opening Scheduled in the sidebar.